**Q: We run long agent conversations on the Claude API and want to try per-message effort. What does the request involve, and what should we check before shipping?**

The request has two parts: a system message and a beta header. Per-message effort concerns the effort setting, whose levels trade cost against quality. Before shipping, check its rules on three points: where in the conversation the system message must go, when a change takes effect, and how long the change holds. The feature also has its own errors and restrictions, which your code should account for. Support is limited to a defined set of platforms and models, so confirm that both of yours are covered in Anthropic's per-message effort documentation.